**Decision guide: choosing a component of Adspirer Search Ads**

Adspirer Search Ads, a Claude plugin for Google Ads and Microsoft Advertising, contains skills, slash commands and one agent. The kind of request determines which component fits.

**If the accounts are not linked yet,** the `/setup` command is the starting point. It connects both ad platforms to Adspirer, has the user pick the accounts to work on, and offers a first look at what is running.

**If the question is what is connected or how much usage remains,** `/status` answers it. The command reports the connected and active accounts along with the share of the plan's usage that is left.

**If the question is about Adspirer as a product,** the `adspirer-search-docs` skill applies. It covers pricing, plans, quota and tool-call limits, what Adspirer can do, connecting an ad account, supported platforms and AI clients, security, and troubleshooting. A general question about quota limits therefore belongs to this skill, while a check on one's own remaining usage belongs to `/status`.

**If the task concerns a Google Ads campaign,** the `adspirer-search-google-ads` skill creates and manages Search, Performance Max, Demand Gen, YouTube and Display campaigns. It also handles keywords, search terms, quality score, bid strategies and sitelinks.

**If the task has several steps,** the agent `adspirer-search-advertising-agent` is intended for multi-step work. It researches paid-search opportunities and competitor ads, plans Google and Microsoft campaigns, and analyzes connected search advertising. Changes require explicit approval.